During a product launch, dozens of Slack channels at a software company are busy with Claude at once, and some requests are turned away. The administrator is puzzled, since only a third of the monthly budget is used.

Two separate limits are at work in Claude Tag. The spend limit caps how much the organization is charged; it doesn't change how fast Claude can work. Claude Tag also applies its own throughput limits on how quickly threads can be started and messages delivered. An organization with many busy channels can hit a throughput limit while the spend limit still has plenty of room. Claude's reply in the thread shows which one was reached: for a throughput limit it says it hit a rate limit and names a short wait.